Support for preserved thinking, the feature that determines whether Claude can use a thinking block sent back from an earlier turn, covers these model IDs:

- `claude-fable-5-2`
- `claude-mythos-5-2`
- `claude-fable-5-1`
- `claude-mythos-5-1`
- `claude-opus-5-6`
- `claude-opus-5-5`
- `claude-sonnet-5-6`
- `claude-sonnet-5-5`
- `claude-haiku-5-5`

The feature's status on Claude Platform is stable.